**GPU training on Databricks serverless compute**

Submitting a GPU training workload to Databricks serverless compute, and managing it afterwards, is done with the `databricks air` CLI commands, which belong to Databricks AI Runtime. Claude gets coverage of those commands through the Databricks plugin listed in the Claude plugin marketplace, where the skill that handles them is called `databricks-ai-runtime`.